**How to list a customer's registered buckets with the Claude Admin API in Python**

Under Enterprise Frontier Safeguards (EFS) on Claude Platform, a customer of yours can hold their own storage bucket. To see which buckets a customer has registered, call `GET /v1/organizations/external_storage`. The Admin API's name for these buckets is External Storage, which explains the path and the `external_storage` resource in the Python SDK.

Narrow the list with the `user_profile_ids[]` filter. It takes customer user profile IDs, the values that begin with `uprof_`, and accepts up to 10 of them. The Python SDK drops the brackets and names the argument `user_profile_ids`:

```python
client = anthropic.Anthropic()

storages = client.beta.organization.external_storage.list(
    user_profile_ids=["uprof_011CZkZCu8hGbp5mYRQgUmz9"],
)

for storage in storages:
    print(storage.id)
```

The method sits under `client.beta.organization`, in the SDK's beta namespace. Its result can be iterated directly, and the loop above prints the ID of each bucket registered for the customer `uprof_011CZkZCu8hGbp5mYRQgUmz9`.

Two details matter when you build the list of IDs:

1. **The limit is 10.** A lookup that covers 25 customers does not fit in one filter, so split the IDs into groups of 10 or fewer.
2. **An empty entry has a meaning.** It matches storage that you hold yourself. If the IDs come from a table in which some rows have a blank profile ID, remove the blanks first when you want only customers' buckets. Include an empty entry deliberately when you want your own storage in the results.